Take a project tag value like `R&D West`, which holds an ampersand and a space. Typed into a Usage and Cost Analytics API URL by hand, it must be URL-encoded, and so must a value containing `+` or another special character. For keys, the characters to encode are `+` and `=`. Passed to the SDK or the `ant` CLI, the same text goes in unencoded, since those tools handle encoding. The brackets in these beta (`analytics-usage-cost-2026-08-24`) forms are a separate matter: cURL sends them as written when given `-g`.